To let a single search surface all tools for one service, give them a shared name prefix such as `slack_` or `github_`, organized by service or resource. Discoverability also depends on clear, descriptive names and on descriptions that contain the words users choose for their tasks. Watching which tools Claude actually finds shows where descriptions need revision. These practices apply to catalogs searched by the Claude API tool search tool.